To finish a demo quickly, Hana considers putting her Zoom signing credential into her web page's JavaScript and creating shared-browsing tokens right in the browser. She also thinks about making the tokens last for a year so that she never has to refresh them.

The Cobrowse SDK authorization reference in the partner-built Zoom plugin, part of Anthropic's knowledge-work-plugins repository, sets three security rules that apply to her plan:

- Generate tokens server-side only.
- Never expose the SDK Secret in client code.
- Use reasonable expiration times.

The tokens are JWTs (JSON Web Tokens), and the SDK Secret is the value that signs them, as in this call, where `customerPayload` holds the customer's claims:

```javascript
const token = jwt.sign(customerPayload, SDK_SECRET, { algorithm: 'HS256' });
```

Hana moves that call to her server, which keeps the SDK Secret out of the page. For expiration she follows the plugin's examples, which set the `exp` claim 3600 seconds after the current time.